"Unable to concatenate protocol sections" is the error that the Step 5 instructions of the clinical-trial-protocol skill (anthropics/healthcare) tell Claude to show if joining the protocol's section files fails. The message asks the user to check that the three files exist and are readable, and it includes the error details:

```
Error: Unable to concatenate protocol sections.

Please check that all section files exist and are readable:
  - waypoints/02_protocol_foundation.md
  - waypoints/03_protocol_intervention.md
  - waypoints/04_protocol_operations.md

Error details: [error message]
```